**Turn-scoped system messages in an agent harness**

A turn-scoped system message is a kind of mid-conversation system message in the Claude Messages API that renders for one turn and costs nothing afterward. It serves an agent harness, the code that runs the tool loop, that nudges the model after each batch of tool results with lines like "request independent reads together." The model receives only the latest copy, and the harness deletes nothing from the history. A model that supports mid-conversation system messages, such as Claude Opus 5.6, is required.